**Q: I've worked with approval gates on other vendors' platforms, where support staff wait for my sign-off before opening data. Is Access Transparency on Claude Platform that kind of thing?**

No. Access Transparency is a recording mechanism rather than an access control. When an Anthropic employee views your covered content, an `anthropic_access` activity is written to your Compliance API Activity Feed, and it arrives within 2 business days of the view. The feature neither grants Anthropic personnel access to your content nor restricts it.

What Anthropic can access is therefore identical before and after enablement. The change is on your side: you receive a record of human views, each under a published reason code such as `safety_review` or `incident_response`.